**Letting Claude know the request hook stepped in**

After your driver's request hook blocks a navigation, the state report is where to record it. Put one entry per blocked navigation into `state_changes`. However many you add, the beta browser toolset (Python and TypeScript SDKs) gives Claude a single line, without a URL. The entry is `{ type: "navigation_refused" }` in TypeScript and `anthropic.tools.browser.BetaNavigationRefused()` in Python.